A developer at a coding bootcamp has instructors who lead sessions and students who attend them, all through one embedded Zoom page. She searches the Zoom Marketplace screens for a setting that separates the two groups and finds nothing. According to the Meeting SDK reference in the Zoom plugin from Anthropic's knowledge-work-plugins repository, the distinction is carried by `ZOOM_ROLE`, the signature role, and its value is set by the app's own logic. That explains why she could not look it up.

The variable is conditionally required and takes two values: `0` means attendee and `1` means host. Her code therefore decides the role, giving students `0` and instructors `1`. For flows in which the host starts the meeting, the reference also lists `ZOOM_ZAK`, the host authorization token.